Only a 200 confirms that a project in claude.ai's new projects experience, the kind that holds remote sessions instead of chats, has been removed. The other results point to different causes. A 403 is a refusal by organization settings. A 409 means the project has sessions that block removal. A timeout, a 429 or any 5xx calls for partial-delete and retry handling, since a project with many sessions can take several calls. Claude Enterprise integrations branch on these results after calling Delete project in the Compliance API.